Standard tool calling, meaning tool use on the Claude API with definitions loaded up front and no search step, is the better choice in three cases. One is a tool count below 10. Another is a workload in which every request uses every tool. The third is a set of definitions so small that it totals under 100 tokens. In each of these, it fits better than the tool search tool, which loads definitions on demand.